Grace, a developer at a small architecture studio, wants her Claude agent to work with the outside services that the studio already uses for project tracking. She has been writing a definition for every action by hand, and each extra service means another batch of them.

MCP servers are the feature to reach for on the Claude Platform. An MCP server connects Claude to third-party tools without the developer having to write a tool schema, which is the hand-written definition that has been taking up Grace's time. Where a service she uses has an MCP server, she connects her agent through it and skips that work.

MCP servers differ from Anthropic's built-in tools (web search, code execution and web fetch), which run on Anthropic's infrastructure, and from Skills, which package a reusable procedure. The Claude Academy course Claude Platform 101 teaches all three.